# Policy Review: Write Approvals in Scheduled Runs

An administrator of Claude Desktop on third-party (3P), version 20.12914.0 or later, proposes this rollout note for scheduled tasks, which are saved prompts run on a schedule: "We set `mcpScheduledTaskApprovalLifetimeDays`, so every Microsoft 365 write in a scheduled run will prompt, and users can see all approvals on the task's page." The review raises four points.

**1. The key doesn't force every prompt.** Built-in connector write tools make a run wait by default, but a Claude tab task in the **Auto** permission mode lets the safety classifier decide most of those calls. On these versions, most Microsoft 365 write tools also don't hold a Code tab run in **Auto** or bypass permissions mode, whether or not that key is set.

**2. The key does narrow one approval.** In the Claude tab, a user's **Allow for all tasks** for such a tool normally extends to scheduled runs. Setting that key, or setting `mcpPersistentAlwaysAllowEnabled` to `false`, ends the extension.

**3. The control that keeps the prompt is `toolPolicy`.** Set the tool to `"ask"`. It then has no lasting option, and each run in which Claude calls it waits for the user. Other connector tools can be approved once with **Allow for all scheduled runs** (Claude tab), **Always allow** (Code tab), or a choice such as **Allow for 7 days** under a time limit. Single-run approvals end with the run, as each run is a new session.

**4. The task's page is incomplete.** Its **Always allowed** list shows removable lasting approvals. An **Allow for all tasks** approval for a plugin's own server can also answer a run, yet appears on the plugin's page. From version 19.56994.0, tasks also need an approval to exchange files with a managed MCP server, which the task's page omits.